Suppose that a teammate needs just one table or figure from your Claude Science analysis and has no use for the conversation that led to it. You don't have to share the whole chat to get it to them, because Claude Science in Claude lets you share a single result on its own.